Before shipping a music-festival logistics agent, a developer writes a wrapper script to keep his federation rule ID and organization ID out of Helm's release history. He is deploying the Helm chart for MCP tunnels on Claude Platform (research preview) with programmatic access, and he assumes those settings are credentials.

They are not. Everything under `api.wif.*`, such as `api.wif.federationRuleId` and `api.wif.organizationId`, is an identifier, so it is no risk for these values to sit in the Secrets where Helm stores release history. The wrapper can go.

The data worth guarding is elsewhere. The chart's setup component, which authenticates through Workload Identity Federation, creates a Kubernetes Secret named `mcp-tunnel` containing the tunnel token and the TLS private keys. That Secret is the sensitive data at rest, so he should apply his organization's standard practices for protecting Kubernetes Secrets to the namespace that holds it.